**One script to format, one to check**

Putting brand formatting onto a document and testing whether a document complies with the brand are two separate jobs, and each has its own listed script. Automatic formatting is assigned to `apply_brand.py`, while compliance checking is assigned to `validate_brand.py`. Both names appear in the `SKILL.md` file of the `applying-brand-guidelines` example skill, which Anthropic publishes in its claude-cookbooks repository on GitHub.